**Q: I'm building a pre-call screen with the Zoom Video SDK for Web. What can I call before there's any session at all?**

Use the static members on the `ZoomVideo` module, which the Zoom plugin's navigation guide groups as the ones for before a session. `createClient()` returns the singleton `VideoClient`, and `destroyClient()` returns `Promise<void>`. For compatibility checks, `checkSystemRequirements()` returns `MediaCompatibility` and `checkFeatureRequirements()` returns `SupportFeatures`. `getDevices(skip?)` returns `Promise<MediaDeviceInfo[]>`, and `preloadDependentAssets(path)` returns `void`. The methods `createLocalVideoTrack(id?)` and `createLocalAudioTrack(id?)` return a `LocalVideoTrack` and a `LocalAudioTrack`. Finally, `VERSION` is a string. A question mark in these signatures marks an optional argument.

```js
ZoomVideo.checkSystemRequirements();
const client = ZoomVideo.createClient();
```